Filling in permit application PDFs is the job of a construction firm's assistant. Its developer has a working Python program that lists a form's fields, but hesitates to include it, fearing that the code will crowd out long conversations with site managers.

An Agent Skill on Claude Platform removes that concern. A Skill is a set of instruction files that can sit alongside executable scripts. An instruction file references a script, and Claude can run that script without loading its contents into context.

In a PDF Skill, for example, `pdf/forms.md` tells Claude, for PDFs with fillable form fields, to run this command from that file's directory:

```bash
python ./extract_fields.py <input.pdf> <fields.json>
```

The path `./extract_fields.py` refers to `pdf/extract_fields.py`, a script that extracts the form fields and stores them as JSON. The developer can bundle the permit program in the same way.